**The `sandbox` service and `cma-dispatcher` before a restore**

The `sandbox` service on Docker Compose and the `cma-dispatcher` Deployments on Kubernetes are what start sandboxes in self-hosted Claude Managed Agents. Before a database restore, stop the `sandbox` service, or scale each `cma-dispatcher` Deployment to 0. Stop your own workers too, as well as the applications that call the server. On Kubernetes, scaling the dispatcher to 0 leaves existing sandbox pods running, so separately stop each sandbox that you suspect.